**Q: We have MCP Tunnels working with OAuth and SSO in place. What else should we be doing to operate it safely?**

Several practices apply to MCP Tunnels (private beta). Restrict the MCP Gateway's `allowed_ips` setting to the smallest CIDR ranges that cover your MCP servers. Set up alerts on log warnings, errors and unusual patterns. Rotate certificates on a regular schedule, or immediately if you suspect compromise. Apply gateway updates promptly and pin images by SHA256 digest.

Limit reach as well: the gateway and cloudflared should have only the network access they require, and each MCP server should expose only necessary functionality. Stored credentials, meaning the `tunnel-data/` directory for Docker Compose or the credentials Secret for Helm, need appropriate file permissions, encryption at rest and secrets management.